The tool search tool in the Claude API lets Claude search a tool catalog and load only the definitions that it needs. It suits an application when any one of five conditions holds: 10 or more tools are available, tool definitions consume more than 10k tokens, tool selection accuracy drops as tools are added, multiple MCP servers are aggregated (200+ tools), or the tool library grows over time.